A test engineer at a travel agency has Claude click through the company's booking site. She wants to change the settings of one action, page loading, and has begun listing every other browser action too, afraid that anything she leaves out will lose its settings.

She can drop that list. In the Claude API's beta Messages endpoint (POST `/v1/messages`), the browser toolset `browser_toolset_20260801` is a single `tools[]` entry with no `name`. Its optional `configs` object holds sparse overrides keyed by member name, where a member is one action in the toolset, such as `navigate`, `screenshot` or `left_click`. Every member key is optional and nullable, and a member whose key is absent keeps its defaults. She only needs a `navigate` key.

An absent, `null` or empty `configs` all mean the same thing, so this entry uses defaults throughout:

```json
{"type": "browser_toolset_20260801", "configs": {}}
```